Graham, a research analyst, can open his lab's internal data service whenever he is signed in to the VPN. When he tries to link Claude to it, the connection fails, even though the address loads fine on his own laptop.

A custom connector links Claude to a remote MCP (Model Context Protocol) server, and Claude makes that connection from Anthropic's cloud, not from Graham's laptop. The server has to be reachable over the public internet from Anthropic's IP ranges, unless the organization connects it through an MCP tunnel, an option on Enterprise plans that isn't available to HIPAA-ready organizations. With no tunnel in place, a server on a private corporate network, behind a VPN, or blocked by a firewall won't connect. Graham's own access over the VPN makes no difference.